**Q:** My Claude Managed Agents script loops for a long while and emits output in small batches. Does the output cap reset each time the agent reads a batch?

**A:** It doesn't reset. With async tools (beta, header `managed-agents-2026-04-01`), the limit on a script's output counts over the script's whole life, and so does the limit on the results of the calls that the script makes. A long loop therefore accumulates toward both limits from start to finish.

Turning on async tools doesn't give you larger values either. Every limit keeps the value that it had, with a single exception: the time limit for a call that becomes an MCP Task.